Batch processing and the Rate Limits API are two Claude Platform features for managing cost and capacity. Batch processing concerns cost: batch requests receive a 50 percent discount. The Rate Limits API concerns capacity and has two functions, reading the rate limits configured for an organization and setting rate limits for workspaces.